A missing ghost icon when starting a chat inside a Claude project is expected behavior, because projects currently don't support incognito mode, Claude's temporary chats that stay out of history and memory. A user who wants one project chat to run without Claude's memory has a different control. Before the first message goes out, the user opens the "+" menu and turns off "Memory".